**Standing rules such as "follow APA citation style" in Word**

A writer who always wants APA citations or a formal tone, who prefers a certain document structure, or who keeps repeating the same workflow background has a standing preference rather than a one-time request. Short lines like "use formal tone" belong in the Instructions field of Claude for Word, the Microsoft Word add-in for Pro, Max, Team, and Enterprise plans. The field sits in the sidebar's Settings, covers all Word conversations, and is separate from its Excel and PowerPoint counterparts.